Claude.ai and Claude Code each offer a way to identify performance bottlenecks, according to Anthropic's October 6, 2025 article "Optimize code performance quickly." Claude.ai is the web interface, where a developer pastes a suspicious function and gets immediate analysis. Claude Code is the agentic terminal coding tool, and it can scan an entire codebase for performance issues.